Claude lets a user open a connected tool directly, with no need to write a prompt first. Anthropic listed this among the new interactive connector features announced on November 10, 2026, which apply where a tool's connector supports them. Once the tool is open, the user can ask for Claude's help from that same screen whenever they want it.